**Q: Do I need to hand-edit the prompts and delete tools for features we don't run? I'd hate for our first Claude for commerce trial to become a month of plumbing.**

Use the configuration flags instead. When you adapt the Claude for commerce blueprint by hand, switching off a system you don't have makes its tools and its prompt lines drop out together. You can also keep a trial small on the backend side. The backend interface is the layer you implement over your own services so the agent can reach them, and a pilot can implement search and product details while stubbing everything else. In short, flags handle systems your business lacks, and stubs cover what the pilot hasn't built yet.